A team member's own settings on Claude's commercial plans include the ability to disable use of that member's individual location data for enhancing product features like web search. This option exists in addition to the control that administrators have in the Enterprise Plan and Team Plan settings. It does not remove Anthropic's mandatory location inference for security and anti-abuse, which applies whatever the member chooses.